New sales hires rehearse cold calls against a simulated buyer, trading forty or more messages per session. The developer expected the tokenizer change to add roughly 30 percent to token counts when moving from Claude Haiku 4.5 to Claude Haiku 5.5. Late in each session, input counts run well beyond that.

Retained thinking explains the gap. Claude Haiku 4.5 kept only the latest turn's thinking blocks in context. Claude Haiku 5.5 keeps the thinking blocks from all earlier assistant turns, and they count as input tokens. A long rehearsal therefore carries more input than the newer tokenizer alone accounts for.

The Claude Platform feature for this is thinking block clearing, which removes older blocks. Without it, the developer should plan for more input tokens in multi-turn conversations on Claude Haiku 5.5.